**Q: New to GitHub Actions here. Where does the workflow file for claude-code-security-review go, and what permissions does it need?**

The Quick Start in the action's README puts the workflow at `.github/workflows/security.yml` in your repository. It begins like this:

```yaml
name: Security Review

permissions:
  pull-requests: write  # Needed for leaving PR comments
  contents: read

on:
  pull_request:

jobs:
  security:
    runs-on: ubuntu-latest
```

Two permissions are granted. `pull-requests: write` is needed so the action can leave comments on the pull request, and `contents: read` gives read access to repository contents. The `on: pull_request` trigger starts the workflow on pull request events, and the `security` job runs on `ubuntu-latest`. The job's steps, a checkout and the review action itself, follow below these lines.